**Q: My Claude Managed Agents prompt says to verify every fact against sources. Can the final answer still be wrong?**

Yes, because a verification standard covers only what is written into it. On one of the authors' runs of the Claude Cookbook orchestrator-pattern notebook, both the orchestrator team and the solo frontier agent verified all twenty facts against nps.gov. Both also built their list of parks from model memory, which put Kings Canyon in the #10 slot that belongs to Great Smoky Mountains (Kings Canyon is #12 by area). The facts were audited, but the way the question was broken down was not. When the premise or the decomposition matters, spend one more delegation on having a worker verify it.